**Q: Telegram bot is locked to `allowlist`. Need to add one more person. Options?**

The `/telegram:configure` skill, part of the Telegram plugin in Anthropic's claude-plugins-official repository, gives two routes once the policy is already `allowlist`, its locked state.

The first is to have the person give you their numeric Telegram ID, which they can get by messaging @userinfobot.

The second is to reopen pairing for a short time. Switch the policy, have them DM your bot to receive a code, approve that code, and switch back:

```
/telegram:access policy pairing
/telegram:access pair <code>
/telegram:access policy allowlist
```

The skill presents this switch as brief, because it treats `pairing` as a temporary way to capture unknown IDs.